**Fetching PDFs, images, and spreadsheets from a claude.ai project**

To get the content of a PDF, image, or spreadsheet that someone uploaded to a project, a Claude Enterprise organization calls Download file content in the Compliance API. Such uploads show up in List project attachments with IDs that begin with `claude_file_`, or with `claude_proj_file_` when the project belongs to the new projects experience (projects where Claude coordinates work in one ongoing conversation). Under either prefix, the entry's `type` value is `project_file`.